Watching companies for signals, building a market list, sharing results at a fixed URL, migrating tables and workflows, creating ad audiences and answering analytics questions each have a skill of their own. Respectively, those skills are account-signals, build-tam, build-view, clay-to-deepline, deepline-ads-audiences and deepline-analytics. All six are among the skills listed for the Deepline plugin in the Claude marketplace.